Chat and Cowork unified usage is counted member by member in an Enterprise organization. Usage counts toward this line, which represents the new unified Claude experience combining chat and Cowork, if the member has access to that experience at the time the usage happens. When an admin turns the experience on for some roles first, reports can list Chat, Cowork, and Chat and Cowork unified for the same day.